An engineering manager reviews the add-ons that his team asks to use with Claude. One developer has requested the plugin for building Base44 apps, and the manager wants to know whether anyone has checked who actually publishes it.

The Claude plugin marketplace shows a developer tier on the listing, and the Base44 plugin carries the tier "Verified." The marketplace explains the label in one sentence: "Verified plugins come from developers whose identity Anthropic has verified." So the answer to the manager's question is that Anthropic has confirmed the identity of the developer behind the Base44 plugin. The label, as worded, concerns who the developer is. The manager can see it on the plugin's page at claude.com/marketplace/plugins/base44, where the same tier note links to a "Learn more" explanation.